**The placeholder `score = 10` in `run_test_case`**

`score = 10` is a hardcoded placeholder in `run_test_case`, the Python function that runs and grades one test case in the Claude Academy course "Building with the Claude API". It lets the overall evaluation pipeline be tested before any grading exists. Every test case receives 10 regardless of what Claude wrote, so the value has to be replaced with actual grading logic before scores become meaningful evaluations of Claude's performance. The `run_prompt` call returns Claude's output for the test case.

```python
def run_test_case(test_case):
    output = run_prompt(test_case)
    # TODO - Grading
    score = 10
    return {"output": output, "test_case": test_case, "score": score}
```